**`fetch` in the Anthropic TypeScript SDK**

`fetch` must be defined as a global function for the Anthropic TypeScript SDK to work in its default configuration. A different implementation can be substituted in one of two ways. In these examples, `"my-fetch"` stands for whichever module provides yours.

The first way polyfills the global:

```typescript
import fetch from "my-fetch";

globalThis.fetch = fetch;
```

The second passes the function to the client constructor:

```typescript
import fetch from "my-fetch";

const client = new Anthropic({ fetch });
```